The CloudBees Unify MCP Server, which connects AI agents to the CloudBees Unify DevSecOps platform, shows five tools for feature flag custom properties on its Claude marketplace listing. All five carry the prefix `flag_custom_properties_`:

- `flag_custom_properties_add`
- `flag_custom_properties_delete`
- `flag_custom_properties_flag_usage_per_environment`
- `flag_custom_properties_list`
- `flag_custom_properties_target_group_usage`

They sit alongside the connector's other feature flag tools, such as `flag_configuration_get`.